Paying $0.50 per million tokens to read a cached prefix, $6.25 to write it for 5 minutes or $10 for an hour, with $5 base input and $25 output, describes Claude Opus 4.5, 4.6, 4.7, 4.8 and Opus 5. A cheaper set of rates drops hits to $0.20, the two writes to $5 and $8, input to $4 and output to $20. Those lower prompt caching prices apply to Claude Opus 5.5 and Claude Opus 5.6.